To put a list of participants on screen with the Zoom Video SDK UI Toolkit, an app calls `showUsersComponent()`. A chat panel comes from `showChatComponent()`, the control bar from `showControlsComponent()`, and the settings panel from `showSettingsComponent()`. When every component should be hidden at once, the method is `hideAllComponents()`, which takes no container. The Zoom plugin's ui-toolkit skill files these under component methods and warns never to call components before `joinSession`.

```javascript
uitoolkit.joinSession(container, config);
uitoolkit.showUsersComponent(container);
uitoolkit.hideAllComponents();
```